**Q: We have no CAD connection, so I typed my variants into a table myself and left `base_model` and `cad_backend` null. I believe that's allowed and the report won't complain about it. Am I reading that right?**

You are. The claude-for-manufacturing variant manifest contract treats a manifest with both `base_model` and `cad_backend` null as a valid hand-authored manifest, and the `trade-study-report` skill handles it silently, with no comment. The contract is designed so that a person can fill in the manifest when no CAD backend is available, which is why every CAD-specific field is optional. Required fields still apply: the header needs `site`, for example, and each variant row needs a `source_ref` saying where its values came from.